**`create_basket` and `add_item`: an inferred relationship**

`create_basket` and `add_item` are the example tools in SEP-2567 (created 2026-03-11), the Model Context Protocol (MCP) proposal that removes sessions. The first returns a `basket_id`, and the second accepts it:

```
create_basket()
add_item(basket_id, ...)
```

The `basket_id` is a state handle, a server-minted ID for state that spans calls. Because the SEP defines no handle concept, nothing marks it as one to the client or the model. The connection between the first tool's output and the second tool's input is inferred from naming and tool descriptions rather than declared.